Six weeks into an AI pilot, a learning and development specialist sees that usage is uneven. She recruited one enthusiastic volunteer per team, yet some teams barely touch the tool. Whom should she train next?

IG Group faced this question when it rolled out Claude for Work and studied its adoption patterns. As Olga Pirog, head of IG Group's Data and AI transformation team, explains in Anthropic's case study: "In teams where managers actively use Claude, team-wide adoption rates were significantly higher than in teams that relied solely on individual champions." A champion here is an individual employee who promotes the tool within a team. IG Group acted on the finding by training and engaging managers first, which the case study says accelerated adoption across departments. For the specialist, IG Group's experience points toward the team managers.